**Worked example: from a request to a tracked meeting**

The Zoom plugin in Anthropic's knowledge-work-plugins repository picks skills for REST and webhook work with this logic from `chooseRestWebhookChain(query)`:

```ts
const q = query.toLowerCase();
const needsRest = /create meeting|update meeting|list users|rest api|\/v2\//.test(q);
const needsWebhook = /webhook|event|meeting\.started|participant|real-time update/.test(q);

const selectedSkills = ['zoom-general'];
if (needsRest || needsWebhook) selectedSkills.push('zoom-oauth');
if (needsRest) selectedSkills.push('zoom-rest-api');
if (needsWebhook) selectedSkills.push('zoom-webhooks');
```

Take the query "Create meeting and track participant count". After lowercasing, `create meeting` satisfies the first pattern and `participant` satisfies the second, so the chain is `zoom-general`, `zoom-oauth`, `zoom-rest-api`, `zoom-webhooks`. The query "List users" yields only the first three of those. A query that matches neither pattern yields `zoom-general` alone. In every case the returned `SkillChain` uses the same list for `selectedSkills` and `executionOrder`.

The plugin's Node.js example shows what the four-skill workflow does at run time. Creating the meeting over REST stores a record with status `scheduled` and zero participants. The `/webhooks/zoom` handler then finds that record in the same in-memory store, using `payload.object.id` as the key. Suppose these events arrive in order:

1. `meeting.started` changes the status to `in_progress`.
2. Two `meeting.participant_joined` events raise the count to 2.
3. One `meeting.participant_left` event lowers it to 1; the count never drops below zero.
4. `meeting.ended` changes the status to `ended`.

The handler answers 200 after each update. Had the first event carried an ID that the store did not hold, the handler would have created a new entry with status `unknown` before applying the change.